An operations lead at a small design agency is deciding whether one add-on for Claude can handle her varied contract chores: starter documents, repeat paperwork, version checks and deadlines. She reads the marketplace listing for Propper, an e-signature plugin, and looks at its skills, the named components that each cover one kind of task. The listed skills include these six:

- `agreement-starter-pack` installs ready-to-use agreement templates.
- `agreement-workflows` supplies shared vocabulary for agreement work.
- `build-gen-template` turns a repeatedly rewritten document into a reusable template.
- `compare-contract-versions` reports what changed between two versions.
- `embed-signing-in-your-app` helps build e-signature into an application.
- `extract-contract-dates` lists an agreement's dates and deadlines.

Four of the six match her chores directly, while the other two cover terminology and developer work.